**No preview events on my Managed Agents stream, and none when I list the session's events either. What am I missing?**

Two things explain it. First, event deltas in Claude Managed Agents (beta) are opt-in: the server emits these preview events only on stream connections, session-level or per-thread, that ask for them with the `event_deltas` parameter. Its name varies by client:

- curl: `event_deltas[]`
- CLI: `--event-delta`
- Java and PHP: `eventDeltas`
- C# and Go: `EventDeltas`

Second, listing will never return them, even after you opt in. Deltas are stream-only, and the server never persists them to the session's event history.